**Q: I work in Python. How do I give a Claude Agent SDK agent access to my Postgres database without letting it write?**

Use DBHub, a database server for MCP (the Model Context Protocol), and configure it through `ClaudeAgentOptions`:

```python
from claude_agent_sdk import ClaudeAgentOptions

options = ClaudeAgentOptions(
    mcp_servers={
        "postgres": {
            "command": "npx",
            "args": ["-y", "@bytebase/dbhub", "--config", "dbhub.toml"],
        }
    },
    allowed_tools=["mcp__postgres__execute_sql"],
)
```

Pass `options` to `query()` along with your natural-language prompt. The write protection isn't in the Python code. It comes from `dbhub.toml`, placed next to the script, where `readonly = true` makes the `execute_sql` tool reject writes. Left unrestricted, that tool runs whatever SQL the agent emits. Set `DATABASE_URL` before running if the file uses `dsn = "${DATABASE_URL}"`.